**A Gmail connection nobody remembers adding**

Carlos, a school district's IT coordinator on Claude Enterprise, spots Gmail and Google Calendar among the organization's connected servers. No colleague recalls setting them up.

He lists them with `GET /v1/organizations/connectors` in the Connectors API (beta, Claude Enterprise only, header `anthropic-beta: ce-connectors-2026-09-16`) and reads `created_by`:

```json
"created_by": {"type": "system_actor", "service": "connector-migration"}
```

A `system_actor` is an automated Anthropic process acting without a member or an API key, and its `service` field, always set on a Connector, names the process. The value `connector-migration` marks the process that turned the organization's earlier Google integrations (Gmail, Google Calendar, Google Drive) into connectors, which explains what Carlos found. The other value, `default-connectors`, marks the process that adds an organization's default connectors.